**Worked example: from drafts to recap in grow-pipeline**

Consider a hypothetical owner running the grow-pipeline skill from Anthropic's small-business plugin, with HubSpot and a mail connector attached and the default output format. The approved list holds 45 prospects. Of these, 35 have verified email addresses and 10 have addresses that were inferred, meaning worked out but not confirmed.

**Drafting.** One draft is a template with only the company name merged in. The skill says such a message is not personalized: if it could go to anyone with two words changed, it is not ready. Claude reworks it.

**Sending.** All 45 messages remain drafts until the owner explicitly approves a batch. Claude flags the 10 inferred contacts and asks about them separately, because the skill bars sending to inferred and verified addresses in one batch. The owner approves the 35 verified prospects and holds the other 10.

**Logging.** Claude asks before writing to HubSpot, since no CRM write happens without a yes. The owner agrees. Claude creates no deal, because none was requested and deals are never created unprompted.

**Delivery.** The default visual artifact is an HTML page in the house style. Stat tiles show 45 found, 45 drafted and 35 sent. Each row displays its reason, 10 rows carry an inferred-contact pill, and every drafted message is a copy block that the owner can copy and send by hand.

**Recap.** A single paragraph covers the market read's findings, the list's size and how it was built, drafted versus sent messages and their recipients, what went into the CRM, and what still needs the owner, here the 10 held drafts.